**Recipe: show Claude's text live and keep the whole reply, in Go**

A command-line tool built on the Claude API Go SDK asks `claude-opus-5-6` for a limerick. It should display the words as they arrive and still have the full reply available afterwards. One loop over the stream can serve both purposes.

```go
stream := client.Messages.NewStreaming(ctx, anthropic.MessageNewParams{
    Model:     "claude-opus-5-6",
    MaxTokens: 64000,
    Messages: []anthropic.MessageParam{
        anthropic.NewUserMessage(anthropic.NewTextBlock("Write a limerick about a lighthouse")),
    },
})
defer stream.Close()

message := anthropic.Message{}
for stream.Next() {
    event := stream.Current()
    if err := message.Accumulate(event); err != nil {
        log.Fatal(err)
    }
    switch eventVariant := event.AsAny().(type) {
    case anthropic.ContentBlockDeltaEvent:
        switch deltaVariant := eventVariant.Delta.AsAny().(type) {
        case anthropic.TextDelta:
            fmt.Print(deltaVariant.Text)
        }
    }
}
if err := stream.Err(); err != nil {
    log.Fatal(err)
}
```

1. Start the request. `client.Messages.NewStreaming` receives an `anthropic.MessageNewParams` with `Model`, `MaxTokens` and `Messages`, and it returns the stream.
2. Prepare an empty `anthropic.Message{}` before the loop. The Go stream offers no `GetFinalMessage()` method, so the program assembles the finished message itself.
3. Feed every event to `message.Accumulate`. That call returns an error, which the loop checks on each pass.
4. Pick out the text for display. The first type switch keeps events of type `anthropic.ContentBlockDeltaEvent`, and the second keeps those whose `Delta` is an `anthropic.TextDelta`. The printable piece is `deltaVariant.Text`.
5. Call `stream.Err()` when the loop is over.

After step 5 passes without an error, `message.Content` contains the complete response, ready for whatever the tool does next with the limerick.